**Q: How long is each part of the adverse event material supposed to be when the clinical trial protocol skill drafts it? I mean the parts on timing, reporting and pregnancy.**

The Step 4 reference file, `04-protocol-operations.md`, in the clinical trial protocol skill of Anthropic's life-sciences GitHub repository gives Claude a line count for each of these subsections:

- 8.3.4 Time Period and Frequency for Event Assessment and Follow-Up: 50 lines
- 8.3.5 Adverse Event Reporting: 50 lines
- 8.3.6 Serious Adverse Event Reporting: 80 lines
- 8.3.7 Reporting Events to Participants: 30 lines
- 8.3.8 Events of Special Interest: 30 lines
- 8.3.9 Reporting of Pregnancy: 40 lines

Serious adverse event reporting gets the most room of the six. The shortest are the subsections on informing participants and on events of special interest.